Missed deposits, missed settlements and mismatched fees show up when a business's books are checked against its payment records. Claude can do that comparison, pairing entries from the two systems on amount and date and listing the ones that disagree. A request such as "Close out March for me. Reconcile my QuickBooks transactions against PayPal settlements, flag anything that doesn't match" starts this work. In the Claude for Small Business plugin, the skill behind it is /close-month.